**Briefing for attorneys receiving a `/privilege-log-review` result**

*What it is.* The privilege-log-review skill is part of the litigation-legal plugin in Anthropic's claude-for-legal GitHub repository. It directs Claude to go through a privilege log, the list of documents for which privilege is claimed, and to sort the entries before production.

*Who answers for the log.* You do. The skill calls itself a first pass and says that the attorney is responsible for the log. It offers no guarantee of correctness on entries marked ✅, its symbol for privileged.

*Who handles the documents.* Producing or withholding a document is also left to you. The skill says it does neither, and puts the sequence this way: "It advises; attorney decides; attorney acts."

*How the review ends.* Claude is told to close with a next-steps decision tree, a menu of possible next moves whose definition sits in the `## Outputs` section of CLAUDE.md. The default version has five branches:

1. Draft the X
2. Escalate
3. Get more facts
4. Watch and wait
5. Something else

The list you see may differ from this one. The skill describes these defaults as "a starting point, not a lock-in," and it instructs Claude to tailor the options to what the review has just produced.

*What to do with the tree.* Pick a branch. In the skill's words, "The tree is the output; the lawyer picks." Selecting the next step is the lawyer's task, in the same way that decisions about the documents and responsibility for the log are.